After connecting a second server to his shop's assistant, Daniel notices that one "refunds" workflow has vanished. His code stores workflows in a dictionary keyed by name, and the newcomer overwrote the old one.

SEP-2640, the Model Context Protocol (MCP) Skills Extension (created 2026-04-23, status Final), addresses this in its non-normative host sketch. Skills are directories containing a `SKILL.md` instruction file, and their names collide both within one origin and across origins. The host's skill registry is therefore keyed by skill identity, meaning the origin and the `SKILL.md` URI together, and never by name.

When two names clash, the registry keeps both entries and qualifies the names for display. Daniel should change his key to the origin-and-URI pair and adjust only the labels. As the name is not the key, a collision never alters how a skill is loaded.